**No-change control as the replacement for a stale baseline**

A no-change control is scored alongside the candidate in an eval hill-climbing round on a Claude-powered app, and the keep-or-revert gate uses it instead of the old baseline number. It applies when time or an environment change separates the baseline from the round, since identical code commonly drifts a few points between measurement days. If a stochastic build lies between the lever being changed and the score, the control must re-run that build, not just the scorer.